**Annotated Python snippet: labeling cost rows by likely payer**

Under Linked billing (Claude Platform OAuth, a Beta Service), some of your app's requests are paid by the customer and some by your organization. The Usage and Cost Analytics API has no payer field and no payer filter, so the label has to be derived from the cost endpoint's `amount` and `list_amount`.

The function assumes rows fetched from the cost endpoint with `user_profile_id` as the only grouping and with `time_bucket_width` omitted. That request shape yields one row per user profile, and it works on the usage endpoint too, but the payer comparison needs the cost endpoint.

```python
from decimal import Decimal

def label(row):
    if row["user_profile_id"] is None:
        return "no profile"
    amount = Decimal(str(row["amount"]))
    list_amount = Decimal(str(row["list_amount"]))
    if amount == 0 and list_amount > 0:
        return "probably paid by customer"
    if amount > 0:
        return "includes our spend"
    return "no cost"
```

**The null check.** A row without a profile ID holds usage that named no profile and usage metered outside requests, for example code execution container time.

**The first comparison.** `list_amount` carries the list price for requests of both kinds, while `amount` is 0 for a customer-paid request. A zero `amount` beside a positive `list_amount` usually means the customer paid for the whole row, hence "probably".

**The second comparison.** For a request you pay for, `amount` is your cost, measured like **Your spend** in the Claude Console. A row covers all of a profile's requests in the time range, so a positive `amount` shows that you paid for at least some of them, and customer-paid requests can be in the same row.